Owen, a technical writer, opens a Claude Code session by pasting a huge product specification as his very first message. That one message makes up most of the conversation. Later he hits a "Prompt is too long" error, and he fears that the summary made during recovery will drop the specification that all his work depends on.

Claude Code 2.1.281 (September 23, 2026) improved recovery for this shape of session. When one very large first prompt dominated the session, the "Prompt is too long" recovery had been leaving that prompt out of the summary. From 2.1.281, the first prompt was summarized on its own. Owen should note that what results is a summary of his specification. To see whether his installation includes the improvement, he runs `claude --version` and looks for 2.1.281 or later.